A verified Claude Ultra account has no five-hour limit, so the subscriber can work at their own pace within the plan's weekly limit. Verification is an automatic check that Anthropic performs on Ultra accounts. If an Ultra account isn't verified yet, a temporary limit applies to it until verification happens.